Claude Cowork runs in the Claude desktop app. From there, Anthropic's knowledge work agent both reads and writes local files, and it works across connected apps, with Slack and Google Drive named as examples. Anthropic gave this description in its June 5, 2026 article announcing "The Claude Cowork product guide," which lists local file access among the agent's core capabilities.